If an MCP client hosts its metadata at `https://example.com/client.json`, the `client_id` inside that JSON has to be exactly `https://example.com/client.json`, and the client is responsible for ensuring the match. Alongside the identifier, the JSON needs a name in `client_name` and a list of redirect URIs in `redirect_uris`. These three properties are the minimum content that the Model Context Protocol (MCP) specification, version 2026-07-28, requires (MUST) in a Client ID Metadata Document.